Kenji's company tracks equipment in an old desktop application, and someone clicks through its windows every morning to enter updates. He would like Claude to do the clicking.

Computer use is the matching feature: it lets Claude operate a desktop app through the developer's program. The Claude Academy course "Tool use with the Messages API" includes it among the techniques it teaches. Trying it asks for more setup than the other techniques. Besides the API key from a Claude Console account that any hands-on attempt requires, Kenji needs a desktop running in a container and his own code to drive that desktop. The course page itself involves no coding, so he builds this afterwards.